Aisha has a checkout-screen wireframe from Claude and has been describing it in words to a new coding session so that it gets built. Claude Desktop on third-party (3P) has a direct route for designs. Where she has Code sessions on the computer, she opens the design's menu and clicks **Hand off to Claude Code**, which opens the **Code** tab with a prompt that asks Claude to build the design.

For a copy in another app, Claude Desktop 20.10192.0 or later can send a design to some apps, such as Canva, Gamma, or Miro. She opens the design and clicks **Export**, and **Send to** lists the supported apps whose connector is set up for her and that she hasn't turned off.

Neither option is available for decks, so her launch presentation can't be handed off or sent this way.